One failure that keeps appearing across many tests in a ported codebase calls for a change to the translation rule that caused it. After the rule is amended, regeneration is limited to the files it affected. Anthropic describes this as the fix moving upstream, in the behavior-matching step of its July 2026 guide "How Anthropic runs large-scale code migrations with Claude Code," whose core insight is to fix the loop that produced the code.